The MCP connector (beta) can leave out an image from a Model Context Protocol (MCP) tool because of the image itself, even when the Messages API request sends `mcp-client-2026-11-21`. This can happen when the image is animated, very small, or in a format other than JPEG, PNG, GIF, or WebP. It can also happen when the images are too large or too many. A `text` block appears where the image would have been.